"How many test cases do I need?" has no answer until the number of runs per case is also chosen. In an eval for a Claude API application, both quantities reduce the same noise, so they belong in one up-front budget. Running each case more times costs the least, and it yields more under a paired design. Adding cases is the next step up in cost. These two knobs are the rep count, R, and the case count, n.